A consultant advising both a legal software firm and a retail chain is asked how much an automated cost review has saved in published tests. Anthropic ran `/claude-api cost-optimize`, a Claude Code command that audits spending in Claude API applications, on four public benchmarks with Opus 5.5 as the baseline. Its article "Reducing cost and improving performance with Claude Platform" reports two results close to her clients' fields. On LegalBench, the command cached part of the prompt, set low effort and processed tasks via the lower cost Batch API. Thinking tokens dropped by ~84%, accuracy moved by less than a point, and cost dropped by ~67%. On tau2-bench retail, it found that ~93% of the prompt could be cached, meaning reused rather than recomputed, which reduced spend by ~73% with no change in the pass rate.